**Can someone show how to collect the IDs of every file Claude generated in its sandbox, using the Python SDK?**

File IDs sit inside the code execution tool results of the Messages API response. Walk `response.content`, keep the items of type `bash_code_execution_tool_result`, confirm that the item's `content.type` is `bash_code_execution_result`, and read `file_id` from each block in the nested `content` list:

```python
def extract_file_ids(response):
    file_ids = []
    for item in response.content:
        if item.type == "bash_code_execution_tool_result":
            content_item = item.content
            if content_item.type == "bash_code_execution_result":
                for output_block in content_item.content:
                    file_ids.append(output_block.file_id)
    return file_ids
```

An ID appears only when Claude saves the file to its output directory, which a Bash call sees as `$OUTPUT_DIR`; files at the top level of that directory are captured when the command completes. Anything written elsewhere stays in the container and isn't returned. Use the IDs to download the files through the Files API.